**Q: Our app leans heavily on prompt caching. Any Claude API price difference between Sonnet 5, Sonnet 5.5 and Sonnet 5.6?**

There is one, and it affects a caching workload directly. A cache hit (reading a prompt prefix from the prompt cache) costs $0.10 per million tokens (MTok) on Claude Sonnet 5.6 and Claude Sonnet 5.5, and $0.20 / MTok on Claude Sonnet 5. Reading 50 million cached tokens comes to $5 on the two newer models and $10 on Sonnet 5.

The other four rates are the same across all three models:

- Base input: $2 / MTok
- 5-minute cache writes: $2.50 / MTok
- 1-hour cache writes: $4 / MTok
- Output: $10 / MTok